Tomás, a freelance developer making a timekeeping helper for a bakery, wrote `get_current_datetime(tool_use.input)` and got a result he didn't expect. His Python function takes keyword arguments, but he had passed it one whole dictionary as a single value.

In the Claude API, `tool_use.input` is the dictionary of arguments from a tool use block, the part of a response in which Claude asks for a function to be called. A function written for keyword arguments needs that dictionary spread out, and Python's `**` unpacking syntax does exactly that:

```python
tool_use = next(b for b in response.content if b.type == "tool_use")
get_current_datetime(**tool_use.input)
```

Each key in the dictionary becomes a keyword argument, and its value becomes that argument's value. Called this way, the function runs with what Claude asked for and returns its output, for example the time string `"14:41:05"`.